**Our security team rotates key material on a schedule. Will that break the key on our Claude workspace?**

I've been told we'd have to go into the settings and pick the key again after each rotation.

**Answer:** You were told wrong. The key material of a customer-managed key (CMEK), the key you hold in AWS KMS, Google Cloud KMS, or Azure Key Vault, can be rotated within the same key without changing anything in the Claude Console. The **Encryption key** selection for the workspace stays as it is.

The limit is "within the same key". Attaching a key is permanent, so you can't detach it or swap in a different one; on Claude Platform, a different key needs a new workspace. CMEK is offered through Enterprise Frontier Safeguards (beta) or Enterprise Data Controls.